The lead of a small mobile app team is unsure whether time spent setting up a coding assistant for their codebase would pay off. He wants to compare the untouched tool with a customized one before asking his team to change anything.

The Code with Claude workshop "How we Claude Code" is built around that comparison. Participants take a real repository and configure it for Claude Code the way Anthropic does internally. The setup covers four things: project context files, custom commands, hooks and subagents. After that, they run the same task twice, once with stock Claude Code, meaning without that configuration, and once with the tuned version. Because the task stays the same across both runs, he can see for himself what difference the configuration makes.